**How do I restore one particular Remote Control session in Claude Code, even if I archived it?**

*The server's stopped and I only care about a single session out of several.*

Pass its ID, running the command in the directory where the server ran:

```
claude remote-control --session-id <id>
```

To find the ID, look at the session's URL at claude.ai/code and copy the text after `/code/`, stopping before any `?`. Claude Code brings back that session alone, and the command exits when the session ends.

Archiving isn't an obstacle on Claude Code v2.1.228 or later. If you archived the session after the server stopped, `--session-id` unarchives it. So does `--continue`, the flag that restores the session the server started with.